A developer deciding how to receive Zoom meeting events has to weigh latency, scope, setup complexity and intended use. Five options are set side by side on exactly those four criteria, namely Webhooks, WebSockets, Meeting SDK, RTMS and Reports API, in a guide called "Retrieve Meeting Details and Subscribe to Events". That guide ships with the Zoom plugin for Claude, a partner-built plugin for planning, building and debugging Zoom integrations, found in the anthropics/knowledge-work-plugins repository on GitHub.